**Which header switches on agent delegation?**

*A teammate insists that I need a special multiagent flag in my request headers before a coordinator can delegate. I can't find one. We call Claude Managed Agents from Python.*

You can't find it because none is needed. Claude Managed Agents is in beta, and the SDK sets the `managed-agents-2026-04-01` beta header automatically on every `client.beta.agents.*` and `client.beta.sessions.*` call. Multiagent sessions, where a coordinator agent delegates to other agents, require no additional header. Delegation is configured in the agent's `multiagent` block:

```python
agent = client.beta.agents.create(
    name="Research assistant",
    model="claude-opus-5-6",
    system="Delegate independent sub-questions to copies of yourself. When a request needs dozens of sources read, start a workflow run.",
    multiagent={"type": "multiagent_20261001",
                "subagents": {"type": "enabled", "predefined_agents": [{"type": "self"}]},
                "workflows": {"type": "enabled"}},
)
```

The `{"type": "self"}` entry lets the agent delegate to copies of itself.